A project timeline for a tide-pool field guide lists the steps for moving a workspace onto the team's own encryption key: write the policy, create the key, attach it. All of the tasks belong to engineers, and none of them depends on Anthropic. The tech lead suspects that something is missing.

Two organization-level conditions belong at the top of the plan. For customer-managed encryption keys (CMEK) on Claude Platform on AWS, the Compliance API has to be on, and Anthropic has to have approved the organization for Access Transparency. Unless both are true, Anthropic can refuse to attach the key.

The second condition is Anthropic's decision, so no AWS permission or key policy edit substitutes for it. The lead adds both checks to the timeline ahead of the attach step.